**Q: I'm writing a skill for Anthropic's small-business plugin. I figured QuickBooks is the default ledger and I should describe Xero as the fallback. Is that how it's done?**

No. The plugin's connector-neutrality rule makes connectors in the same category peers: "A ledger is a ledger. A CRM is a CRM. A mailbox is a mailbox." QuickBooks and Xero both belong to the accounting ledger category, so neither may be ranked over the other. A skill must not call any same-category connector the default, the primary, the one that takes precedence, the fallback vendor, the alternate or the lesser path. The instruction is to name what the owner has connected and run on that.